How We Claude Code, a workshop in Anthropic's anthropics/cwc-workshops repository, is a three-phase walkthrough of an AI-assisted product development workflow. It begins with an open-ended idea, turns that idea into a written spec, continues to a set of design explorations, and finishes with a runnable React app whose components are verifiable at runtime.